**My IAM role already has `aws-external-anthropic:CreateInference`, which I assumed was enough. Why does Claude Platform on AWS return a 403 `permission_error` mentioning `sts:TagGetWebIdentityToken`?**

`CreateInference` alone doesn't cover the call. To use the Claude Platform on AWS API, an IAM principal (the user or role making the request) needs three actions:

- `aws-external-anthropic:CreateInference` on your workspace
- `sts:GetWebIdentityToken`
- `sts:TagGetWebIdentityToken`

A 403 `permission_error` that names either STS action has the same fix: grant both STS actions, even if the message lists only one. Check which principal the error message names, because that is the principal that must receive the grant.